**Q: My understanding is that MVB Bank doesn't have Claude do everything, and still uses RPA for the rote parts. Correct?**

Correct. In MVB Bank's automation design, as described in Anthropic's case study, Claude handles only the steps that call for judgment, such as working out what a document means. Robotic process automation (RPA) and other established tools carry out the routine steps. The effect is that AI is used only where it is needed. Loan files show the split: a worker built on Claude reads the file and finds the information the process requires, and an RPA worker then enters that data into the bank's system.